**Reference: the tools of the WeInc connector for Claude**

WeInc, listed in the Claude marketplace, is a connector for making a real website and publishing it without leaving a Claude chat. Sites can be for any business or project and can use the owner's domain, a contact form and online booking. Edits are made by chat, and the user's sites are displayed there as picture cards.

The connector supplies 18 tools. They are grouped below by the words in their names.

| Name pattern | Count | Tools |
|---|---|---|
| Contains "website" | 8 | `create_website`, `edit_website`, `my_websites`, `publish_website`, `read_website`, `start_website`, `website_details`, `website_enquiries` |
| Ends in "domain" | 2 | `check_domain`, `connect_domain` |
| Begins with "add" | 2 | `add_item`, `add_booking` |
| Other names | 6 | `browse_styles`, `contact_button`, `import_page`, `request_change`, `search_check`, `site_qr` |

WeInc's listing describes the work in terms of everyday requests. Once a site is published, three follow-ups are available:

- The question "any new enquiries?" lets the owner read the messages that visitors submitted through the site's contact form.
- The question "is my site on Google?" reveals whether search engines are able to read the site.
- A request for a QR code returns a printable code that opens the site.